**What `domain_already_exists` compares**

The `domain_already_exists` code (status `409`) looks at two fields of a domain entry, `match` and `action`. When another entry in the Bundle has the same values for both, the Claude Tag API answers:

```text
another Bundle Domain of the bundle has the same match and action
```

List order inside `match` is ignored. The C# and Go SDKs name the fields `Match` and `Action`, and Rust names the first one `request_match`. The existing entry's ID is in `error.details.domain_id`. This API is in beta and serves Claude Enterprise organizations only.